Oskar came back to Claude Code after a few weeks off and pressed Tab to switch thinking on, as he always had. It no longer toggled anything. He did notice that the file list popping up after he typed `@` felt much quicker in his repository.

Both observations trace to Claude Code 2.0.72, released December 17, 2025. That release changed the thinking toggle from Tab to Alt+T to avoid accidental triggers, so Alt+T became the shortcut that Oskar needed for turning thinking on or off. It also improved the speed of @ mention file suggestions, the list of files offered when you reference a file with `@`. The reported gain was about 3× faster, and that figure applied to git repositories.